Priya runs training sessions at a logistics firm and wants attendees to assemble an agent around a warehouse scenario. Her first attempt was an empty folder that she filled by guessing which files were needed.

The anthropics/agent-sdk-workshop repo, which holds hands-on workshop materials for the Python Claude Agent SDK, gives her a better starting point. A breakout there is an exercise in which attendees assemble pre-built tools and sub-agents into an agent for one use case. A new one begins as a copy of the template directory `extend/_template/`, placed at `02-breakouts/your-name/`:

```bash
cp -r extend/_template 02-breakouts/warehouse-ops
```

Here `warehouse-ops` is Priya's own choice of name. All breakouts share one shape (`config.py`, `run.py`, `README.md` and `data/`) and use the same `_shared/` runner, so a facilitator who has learned one breakout can run any room, hers included.